To add a new deployment through the Claude API's beta Deployments API, a client sends a POST request to `/v1/deployments`, the operation named Create Deployment. To see which deployments exist, it sends a GET request to that same path, the operation named List Deployments. The choice of method decides whether the call creates or lists.

```http
# Create Deployment
POST /v1/deployments

# List Deployments
GET /v1/deployments
```